**`/plugin marketplace add` with a declared source**

`/plugin marketplace add` registers a plugin marketplace in Claude Code. When the marketplace is declared under `extraKnownMarketplaces` in user or managed settings and `/plugin marketplace list` doesn't show it, type the source the way the entry writes it. Take an entry with this `source` object:

```json
{ "source": "github", "repo": "acme-corp/claude-plugins", "ref": "v1.2.0" }
```

The matching command is:

```text
/plugin marketplace add acme-corp/claude-plugins#v1.2.0
```